Before signing off on a rewrite, a test lead at an insurer needs to know which steps in handling a claim should stay the same and which will be new. The illustrative C-to-Java migration in Anthropic's Code Modernization Playbook, facilitated by Claude Code, separates the two.

The original C program ran these business steps after reading a claim:

```c
validate_claim (&claim);
calculate_payout (&claim);
update_status (&claim);
```

The Java `processClaim` method makes these calls:

```java
validateClaim(claim);
calculatePayout(claim);
updateClaimStatus(claim);

// Modern additions: async processing, event publishing
publishClaimEvent(claim);
return claimRepository.save(claim);
```

Validating the claim, calculating the payout and updating the status are preserved in the same order. Two modern elements follow: publishing a claim event and saving the claim through a repository. For a migration shaped like this one, the test lead would compare the first three steps with old behavior and treat the last two as additions.